**Q: While testing against the MCP Registry I think I found a security hole in the registry service itself, not in any listed server. Should I file it as an "Abuse report"?**

No. For a security vulnerability in the MCP Registry itself, follow the MCP community SECURITY.md:

```
https://github.com/modelcontextprotocol/.github/blob/main/SECURITY.md
```

The abuse process covers a different case: a spam or malicious server listed in the registry. Those are reported as abuse to the underlying package registry (such as NPM, PyPI or DockerHub) and through a GitHub issue on the registry repo whose title begins `Abuse report: `. Since your finding concerns the service at `https://registry.modelcontextprotocol.io`, which is currently in preview, the SECURITY.md of the Model Context Protocol community is the one to follow.